**How to add Claude in Microsoft Foundry to a Java (Maven) or Rust build with Entra ID**

Requests to Claude in Microsoft Foundry can come from an Anthropic client SDK, from direct HTTP such as cURL, or from the `ant` CLI, and features such as the 1M-token context window are available on the platform. These steps cover the SDK route for Java and Rust, including the extra library for Microsoft Entra ID, a token-based way of authenticating to Foundry.

**Java**

Step 1. Declare both Anthropic artifacts, the core SDK and the Foundry artifact. One alone is not the full setup.

```xml
<dependency>
    <groupId>com.anthropic</groupId>
    <artifactId>anthropic-java</artifactId>
    <version>3.27.0</version>
</dependency>
<dependency>
    <groupId>com.anthropic</groupId>
    <artifactId>anthropic-java-foundry</artifactId>
    <version>3.27.0</version>
</dependency>
```

A Gradle build uses the same group, artifact IDs and version in two `implementation` lines.

Step 2. For Entra ID, add the Azure Identity library, `com.azure:azure-identity`. Use the latest version published on Maven Central.

**Rust**

Step 1. Turn on the `foundry` feature of the `anthropic` crate, and add `tokio` with the `macros` and `rt-multi-thread` features.

```bash
cargo add anthropic --features foundry
cargo add tokio --features macros,rt-multi-thread
```

Step 2. For Entra ID, add the Azure Identity library along with `anyhow` and `azure_core`.

```bash
cargo add anyhow azure_core azure_identity
```

The two languages differ in where Foundry support comes from. Java delivers it as a second artifact beside the core SDK, while Rust keeps it inside the main crate behind a feature flag. In both languages, step 2 applies only to projects that authenticate with Entra ID.